# How to Control How Much Claude Checks With You

These steps apply to the new Claude experience, in which Claude Cowork and chat share one conversation (rolling out on Pro, Max, and Ultra plans, and available on Team and Enterprise where Chat and Cowork unified is turned on).

1. **Find the permission setting.** It sits in the message box, governs the entire conversation, and can be changed whenever you like.

2. **Choose Auto or Manual.** With Auto, Claude proceeds without pausing to ask about each step, and automated safety checks run ahead of most actions. Auto is rolling out as the default on Pro, Max, Ultra, and Team plans. With Manual, Claude asks before acting and you allow or decline each action. Manual is the default on Enterprise plans, except in the Cowork side panel in Chrome.

3. **Single out individual connector tools.** A connector links an app such as Gmail or Slack to Claude. Set a connector tool to "Always ask," and Claude is built to request approval before every use of that tool.

4. **Know the limits of deletion protection.** When you give Claude access to a folder in Claude Desktop, it can read, organize, and create files there while the app is open. By default, Claude asks before it permanently deletes files in connected folders. This protection leaves out computer use, where Claude operates apps on your screen, and it leaves out the files a task keeps for itself in the cloud or on your computer.

5. **Watch high-stakes work.** When a task sends messages or changes important files, stay close and review what Claude does. You can stop or redirect it mid-task.